While tuning a translation agent, an engineer wants to mark on a chart where each request to the model begins and ends. He has been estimating those points from the gaps between chat messages.

The beta List Events endpoint for Managed Agents sessions on Amazon Bedrock lists five span event types: `span.model_request_start`, `span.model_request_end`, `span.outcome_evaluation_start`, `span.outcome_evaluation_ongoing` and `span.outcome_evaluation_end`. The first pair fits his chart, and the `types[]` query parameter limits the response to it:

```http
GET /anthropic/v1/sessions/{session_id}/events?types[]=span.model_request_start&types[]=span.model_request_end
```

The three `span.outcome_evaluation_*` types belong to outcomes and reference the `outcome_id` of a `user.define_outcome` event. Amazon Bedrock does not support outcomes, and a request that sends `user.define_outcome` there fails with a 400 error.